**Half my tools call third-party APIs, and our homemade sandbox for Claude's scripts blocks network egress. How do those tools work at all?**

They run outside the sandbox. Self-managed sandboxed execution is the way to do programmatic tool calling (Claude calling your tools from code) safely on your own infrastructure, and the container applies security restrictions such as no network egress. Any tool that needs external resources therefore requires a protocol for running its calls outside the container.

Designing that protocol is your job. In this approach you manage both the infrastructure and the inter-process communication between the sandbox and your tools, and the setup is complex to build and maintain. In Anthropic's managed version, Anthropic handles secure tool call communication for you.